**Reproducible runs without live lookups**

Avoiding runtime authentication and data drift, and keeping runs fully reproducible, is why one claims-screening pipeline reads its enrichment from disk. The files sit in `$CLAUDE_HEALTHCARE_DATA/fraud-detection/data-cache/enrichment/`, put there by `scripts/fetch-enrichment.js` and read through `scripts/enrichment.js`. The CMS Coverage, ICD-10 and NPI Registry MCP servers that ship with the healthcare plugin are not pipeline dependencies; they are reserved for interactive adjudicate/synthesize exploration. This is the design of the fraud-detection skill in Anthropic's anthropics/healthcare GitHub repository.